**A first finance task for Claude**

A good first task for Claude in finance work draws on the sources you have set up, such as a connected ledger and project templates, and is something you can easily check. Variance commentary for a single cost center is a fitting example. Run it on a month that is already closed, where you know the reason for each variance, and keep that month's approved commentary out of the project for this test.